**Q: I want my Claude Managed Agents agent to get a second opinion from another model partway through a turn. Do I add that model to `predefined_agents`?**

No. What you want is an advisor, and it's a separate setting in the `multiagent` block. The `predefined_agents` list is for agents that take on work.

```json
{
  "multiagent": {
    "type": "multiagent_20261001",
    "advisor": { "type": "enabled", "model": "<model id>" }
  }
}
```

This lets the primary thread, the session-level event stream of the agent that the session runs, consult the named model mid-turn. No other thread can consult it, and consultations are billed at the advisor model's rates. Managed Agents is in beta, and advisor models are not available on Amazon Bedrock.